**What kind of key does EFS on Google Cloud use?**

An encryption key at the HSM protection level, held in Cloud KMS. A company that serves Claude to end customers with Enterprise Frontier Safeguards (EFS, beta) and wants its own key first settles on a location that meets its data residency rules. It creates a key ring there with `gcloud kms keyrings create KEY_RING --project=KEY_PROJECT_ID --location=LOCATION`. The two properties of the key are then set by the last two flags of `gcloud kms keys create`:

```bash
gcloud kms keys create KEY \
  --project=KEY_PROJECT_ID --keyring=KEY_RING --location=LOCATION \
  --purpose=encryption --protection-level=hsm
```